# Plugins and HTTP hooks in Claude Code 2.1.326

A Claude Code plugin can bring hooks and MCP servers with it, and its `plugin.json` file describes it. Version 2.1.326, released on November 16, 2026, changed how plugins load and how they are removed.

## Loading

Before that release, Claude Code refused an enabled plugin whose `plugin.json` had a malformed display field. Version 2.1.326 let such plugins load, and their hooks and MCP servers loaded with them. A plugin that had been enabled but inactive could therefore become active after the update. Administrators were told to check the plugins they deploy.

## Hook requests

An HTTP hook sends a request and has a `headers` setting. The release made HTTP hooks ignore two entries in that setting, `Content-Length` and `Transfer-Encoding`. The length of the request was taken from its body instead.

## Uninstalling

MCP bundles are `.mcpb` or `.dxt` files, and files are extracted from them. As of 2.1.326, uninstalling a plugin also deleted the files extracted from its MCP bundles. There was one exception: when another plugin used the same bundle, the extracted files stayed.

## Answering the questions in `/plugin`

The uninstall, remove and switch questions in `/plugin` became lists in the same release. The keys that operate them are these:

| Key | Effect since 2.1.326 |
|---|---|
| Arrow keys | Move through the list |
| Enter | Answer with the selected choice |
| Esc | Cancel |
| `y`, `n`, `u` | No longer answer the question |

Running `claude --version` shows which version is installed, and so whether these changes are present.